**Two clusters, one new log line: keep going**

Say your Claude Enterprise MCP tunnel runs on two clusters, and after a test tool call only the first has logged anything new. Verification isn't done. Have the member make the call again, and again if needed, until the second cluster also records a fresh line, unless the procedure you're following singles out one install. If that second cluster is a newly added install, the result to wait for is `request completed` with status `200` or `202` in its `mcp-proxy` log.